**Claude CLI binary: how its download is retried**

The Claude CLI binary is the agent helper through which Claude Desktop on third-party (3P) runs chats, tasks, and Code sessions. After an interrupted download, the user retries it by starting a new conversation or task. In Claude Desktop 4.23118.0 or later, clicking **Import** in the claude.ai import wizard also makes the app try the download. The app tries again after a restart too, except when `isClaudeCodeForDesktopEnabled` is `false`, the value that turns Code off.